**My `PreToolUse` hook blocks a command, yet no `permission_denied` event arrives. Which permission setting turns that on?**

None does. In every configuration, `SDKPermissionDeniedMessage` in the TypeScript Agent SDK (the system event with `subtype: "permission_denied"`) skips denials decided on the `PreToolUse` hook path. Changing `canUseTool`, `permissionPromptToolName` or `permissionPrompts` won't make the event report them.

The exclusion covers more than a hook denying the call directly. It also applies when your hook returned allow or ask and a deny rule overrode that decision. Don't read the absence of this event as proof that a call went through. The authoritative record of denials is `permission_denials` on the result message.